**Personal use of Anthropic services and Japanese consumption tax**

Someone in Japan who pays for an Anthropic plan for personal use bears the 10% Japanese consumption tax (JCT), charged from April 1, 2026, just as they would with other services in Japan. Corporations that are subject to consumption tax can use Anthropic's qualified invoices to receive a kind of credit that individuals cannot get: input tax credits.